A graduate student named Hiro keeps a dozen small analysis projects on his laptop. He likes one color theme and one editor mode in Claude Code, and he does not want to set them up again in each folder.

The user settings file fits. It lives at `~/.claude/settings.json`, where `~/.claude` is the `.claude` folder in his home directory. Anything saved there applies to him in every project on that machine. Claude Code intends the file for personal preferences: theme, editor mode, default model and his own permission rules.

Its reach ends at the laptop. When a labmate clones one of Hiro's repositories, the labmate's machine gets nothing from this file. A Claude Code cloud session, which runs on a different machine, gets nothing from it either.